Anthropic's page for the webinar "Inside Claude for Financial Advisors" announced a one-time usage credit. The credit came with conditions: it was for advisory firms, and those firms had to set up a new Claude Enterprise plan by September 30. The page mentioned the credit as part of the webinar's walkthrough of how to get a firm started with Claude for Financial Advisors.